**`modelUsage` and `model_usage`**

`modelUsage` (TypeScript) and `model_usage` (Python) are fields on the Claude Agent SDK result message that break token usage down by model, with subagent usage included. The field is a running total, like `total_cost_usd`, so values from a call's successive results should not be added together. Its `costUSD` figures are client-side estimates, not billing data. In TypeScript:

```typescript
for await (const message of query({ prompt: "Summarize this project" })) {
  if (message.type !== "result") continue;
  for (const [modelName, usage] of Object.entries(message.modelUsage)) {
    console.log(`${modelName}: ${usage.outputTokens} output tokens`);
  }
}
```